`Connection lost before a response was produced` is the message that ends a Claude Code turn when the connection keeps dropping after Claude has finished thinking but before it has started any text or tool call. Claude Code first re-issues the request up to two times in quick succession at that point. An earlier drop is handled differently: if Claude has not completed any part of its response, including its thinking, Claude Code re-issues the request with exponential backoff and the turn continues, even when some text had already begun streaming.